Some admin keys from claude.ai or the Claude Console already work in every organization under a parent organization, and they go on doing so. A new key created in claude.ai won't have that reach. Unless the parent is enrolled in Centralized Management, which is required for creating new cross-organization keys, a program that handles multiple organizations needs one key per organization. The reason is that claude.ai issues each new Enterprise Admin API key for a single organization, the creator's own.